Progressive token accumulation is the standard behavior of the context window in Claude API requests. A turn has an input phase, made of the whole prior conversation plus the newest user message, and an output phase, whose response joins the input of the following turn. Earlier turns are preserved completely. The total therefore keeps rising until the window's limit cuts off Claude's output. Chat interfaces such as claude.ai have another option: they can also manage the window on a rolling "first in, first out" basis.